A volunteer treasurer at a community choir received an email posing as the concert venue and asking for a deposit to be sent to a new account. She spotted the fake in time. Now she wonders whether the same sender is writing to other small groups, and she would like her discovery to be useful beyond her own inbox.

The Malwarebytes plugin for Claude lets users report suspicious indicators back to Malwarebytes to help protect others. The plugin checks links, emails, phone numbers and domains against Malwarebytes threat intelligence, and reporting sends information in the other direction, from the user to the company. Its tool list includes `reputation-report`, alongside checking tools such as `reputation-check_email`. The treasurer could use the plugin first to verify the sender's email address and then to report it to Malwarebytes.